Jamal often asks Claude Code to comb through test logs while he builds a feature, and the log output crowds the conversation he cares about. He has resorted to a second terminal, where he re-explains the log-reading job each time.

A subagent fits this. Each Markdown file in `.claude/agents/` with `name` and `description` frontmatter defines one, with its own system prompt, tool access and optionally its own model. Jamal's file starts with these fields:

```yaml
name: log-reader
description: Reads test logs and summarizes failures
```

Each subagent runs in its own context window when the user or Claude invokes it, which makes subagents useful for parallel work or isolated tasks. The log reading happens in the subagent's context window, separate from the one where Jamal is building his feature.